Priya keeps the books for her family's landscaping company in QuickBooks and never filled in what kind of business it is. When she asks Claude for a monthly content plan, it asks about her industry before pulling any sales. That comes from the pre-flight check in the content-strategy skill of Anthropic's Small Business plugin.

With QuickBooks as the data source, Claude first calls `company-info` to see whether `Industry` is populated. If the field is missing or reads "Unknown", Claude asks: "I need your business category to pull the right seasonality benchmarks. What industry are you in?" It saves her answer with `quickbooks-profile-info-update` and confirms, "Profile updated. Ready to pull your sales data." If the profile is already set, Claude moves on. PayPal and Square do not require this profile setup, so the check applies to QuickBooks only.